A founder with no analytics background wants to know why repeat orders at her tea shop slowed down, but she has no idea which kind of analysis would answer that. Choosing the method is often the hard part. In Triple Whale's agent system, described in Anthropic's case study, that choice belongs to a component called the Step Planner. The Step Planner is powered by Claude, and its job is to determine the optimal analytical strategy for each business question. The purpose given is to ensure that every analysis follows the appropriate approach. For the tea seller, the strategy for her question is worked out by the Step Planner, so she does not need to specify it herself.